A prototype shop receives only a 3D file from a startup, with no drawing attached, on a day when no CAD software is connected. The estimator asks whether the file is any use.

The rfq-to-quote skill in the Claude for Manufacturing plugin treats a STEP file with no drawing as path C1 of its design step, step 7. With no CAD available, it reads the STEP as a text file under the label "C1: STEP read without CAD (unverified)", citing every value and labelling each one unverified. If that cannot be done, the next option is a hand-entered feature list. If that is not available either, step 7 is skipped for the line, and the skip is labelled.